Dana, a technical writer, drafted instructions for checking house style and saved them as `skills/style-check.md` in her team's add-on folder. The Claude Agent SDK session loads the folder, but her new ability never shows up among the available ones.

Her folder is a plugin, and the instructions are meant to be a skill. Under `skills/`, each skill needs its own subdirectory containing a file named `SKILL.md`. She rearranges the files:

```text
docs-plugin/
└── skills/
    └── style-check/
        └── SKILL.md
```

Flat Markdown skill files belong to a different location, `commands/`. Claude Code supports both locations, and `skills/` is the one to use for new plugins. After the fix, Dana looks for the namespaced skill in the `skills` list of the init message (the system message with subtype `init`) and runs it by sending `/docs-plugin:style-check` as the prompt.